# Design Note: A Status Timeline for Managed Agents Sessions on Amazon Bedrock

**Goal.** Show an operator what a Managed Agents session on Amazon Bedrock and its threads have been doing, using the beta List Events endpoint.

**Query.** The `types[]` filter narrows the list, and the default `asc` order is chronological by `processed_at`.

```http
GET /anthropic/v1/sessions/{session_id}/events?types[]=session.status_running&types[]=session.status_idle&types[]=session.status_rescheduled&types[]=session.status_terminated&types[]=session.thread_created&types[]=session.thread_status_running&types[]=session.thread_status_idle
```

**Session lane.** Four events drive the top row of the timeline. We label `session.status_running` as "Working", since the agent is active. We label `session.status_idle` as "Waiting for input", since the agent has paused for the user. `session.status_rescheduled` becomes "Recovering", because the session is coming back from an error state and has been rescheduled for execution. `session.status_terminated` becomes "Ended". We avoid labelling it "Failed" or "Succeeded", because the same event marks termination by error and termination by completion.

**Thread lanes.** A new lane opens on `session.thread_created`. The service emits this event when a child thread is created and writes it to the parent thread's output stream, which is how a client watching the session learns that a child exists.

Inside a lane, `session.thread_status_running` marks the moment a thread begins executing, and `session.thread_status_idle` marks the moment it yields to await input. Each of these is emitted on the thread's own stream. For child threads, each is also cross-posted to the primary stream, so a child's running and idle transitions are visible there too.

**Rule for rendering.** Events whose type begins with `session.status_` update only the session lane, and events whose type begins with `session.thread_status_` update only a thread lane.